**Comparing five campaign skills in Adspirer Search Ads**

The Adspirer Search Ads plugin for Claude divides its paid-search work among named skills, each a component with its own task. Five of them deal with campaigns, competitors and ad copy, and they differ in job, scope and stated approval rule.

| Skill | Job | Scope | Stated approval rule |
|---|---|---|---|
| `adspirer-search-agent` | Coordinates paid-search tasks, preserves brand context, routes work to the focused Adspirer skills | Google and Microsoft | Approval before changes |
| `adspirer-search-campaigns` | Plans and creates campaigns from research | Google Ads or Microsoft Advertising | Campaigns are user-approved and created paused |
| `adspirer-search-competitors` | Researches public competitor ads and messaging | Domains the user supplies | None stated |
| `adspirer-search-creative` | Writes and refreshes search-ad copy using brand evidence and supported formats | Google and Microsoft | Approval-controlled updates |
| `adspirer-search-google-ads` | Creates and manages campaigns | Google Ads | None stated |

The first skill is a coordinator, while the other four each handle a narrower subject. Two of those four create campaigns. `adspirer-search-campaigns` works on either platform and starts from research. `adspirer-search-google-ads` is specific to Google and spans five campaign types: Search, Performance Max, Demand Gen, YouTube and Display. Its topics include keywords, search terms, quality score, bid strategies and sitelinks.

`adspirer-search-competitors` is the research skill of the group. It looks at ads and messaging that are public, and the user provides the domains it examines.